**From a comma-formatted question to a calculator input**

The product 18,538,003,464,660 was Claude's reply to "What is the result of 1,984,135 * 9,343,116?" in a published sample run. Claude had passed `{'expression': '1984135 * 9343116'}` to a calculator tool, with no commas in the numbers, and received the value `18538003464660` from the application before writing its answer. The run is shown in the April 3, 2024 Claude Cookbook recipe titled "Using a calculator tool with Claude", a Python example whose code names `claude-opus-4-1` as the model.